**Q: My Guzzle client has a 5-second timeout and I pass it to the Claude API PHP SDK as `'transporter'`. The call failed after more than 15 seconds. Why, and what do I catch?**

That timing comes from retries. When an attempt times out, the PHP SDK tries again, so the elapsed time can reach the timeout multiplied by (`maxRetries` + 1), plus the backoff waits between attempts. With the default `maxRetries` of 2 and a 5-second timeout, that is three attempts: 15 seconds before backoff is counted.

Once the retries are used up, the call throws `Anthropic\Core\Exceptions\APIConnectionException`, which is the class to catch. To shorten the worst case, lower either the Guzzle timeout or `'maxRetries'` in `requestOptions:`.